**Q: I tried listing Managed Agents session threads on Bedrock with curl and couldn't figure out where my credentials go. Is there a working shape for the command?**

The call to List Session Threads in the beta Managed Agents API on Amazon Bedrock is signed with AWS Signature Version 4 (SigV4), using your AWS credentials:

```bash
curl https://bedrock.$AWS_REGION.amazonaws.com/anthropic/v1/sessions/$SESSION_ID/threads \
    -H 'anthropic-version: 2026-10-21' \
    -H 'anthropic-beta: managed-agents-2026-04-01' \
    --aws-sigv4 "aws:amz:$AWS_REGION:bedrock" \
    --user "$AWS_ACCESS_KEY_ID:$AWS_SECRET_ACCESS_KEY" \
    -H "x-amz-security-token: $AWS_SESSION_TOKEN"
```

Your access key ID and secret access key go into `--user`, joined by a colon. The session token travels in the `x-amz-security-token` header. `$AWS_REGION` shows up twice, once in the host name and once in the `--aws-sigv4` string, and `$SESSION_ID` names the session whose threads you want.